Long coding tasks on the Claude API became about two thirds cheaper at one setting and about 30% to 52% cheaper at another in Anthropic's measurements, and they ran faster too. Those settings are the `low` and `medium` effort levels, each compared with `high`. The discount is paid for in quality, by an amount that varies with the task and the model: the decline was 3.3 points on one research agent but reached 34 points in the worst case.